**We manage agents as infrastructure code. Is there a separate Terraform resource for MCP tools?**

The toolset goes on the agent resource itself. With the Terraform provider, a Claude Managed Agents (beta) MCP toolset, which configures the tools of a Model Context Protocol server, belongs in the `tools` argument of an `anthropic_beta_agent` resource. The settings nest under an `mcp_toolset` key:

```hcl
tools = [
  {
    mcp_toolset = {
      mcp_server_name = "github"
      default_config  = { enabled = false }
      configs = [
        { name = "get_issue", enabled = true },
      ]
    }
  },
]
```

This enables only `get_issue`. The `mcp_server_name` must match the name of a server declared on the agent, because the API rejects a toolset that references no declared server.